At an online travel agency, a cloud admin has just created a storage bucket, which came with its own encryption key. To save time, she plans to reuse that key to encrypt the data of the workspace behind an internal fare-analysis tool.

Enterprise Frontier Safeguards (EFS, in beta) on Claude Models on Google Cloud (Anthropic managed) calls for two separate keys here. The bucket's key is created along with the bucket, and the customer-managed key for the workspace has to be a different one.

She creates the second key in Google Cloud KMS. Then she registers it with Anthropic under **Encryption keys**, on the Claude Console's Data retention page with **Organization** selected. While following the customer-managed key instructions, she uses the **Claude Platform** tab and stops before **Attach the key to a workspace**, since attaching comes later, when EFS is turned on. Customer-managed keys must be turned on for the organization.